**"Apply template to common areas"**

"Apply template to common areas" is a Zoom Phone API endpoint in the Common Areas table of the granular OAuth scopes reference, a file of the partner-built Zoom plugin in the anthropics/knowledge-work-plugins repository. It has a write scope named after the action itself, and no other Common Areas endpoint uses it. The scope comes in two variants:

```
phone:write:apply_template_to_common_areas:admin
phone:write:apply_template_to_common_areas:master
```